A scientist who gets stuck partway through a project is not bound to earlier commitments: a fixed choice can be released mid-project, and the choices left open give room to pivot, which makes the project resilient. Those are principles of the Parameter Fixation Strategy skill in Anthropic's bio-research plugin, which also claims, with Illumina as its historical example, that the best technologies emerged from working within constraints.